A value of 1.5 becomes 1 when it is sent as a temperature from an OpenAI SDK to Claude, because Anthropic's OpenAI SDK compatibility layer caps the field at the top of its inclusive 0 to 1 range. Lower numbers fall within that range, except on Claude Mythos Preview and Claude 4.7 and later models, which reject anything under 1 with a 400 error. Combining the two sampling controls is a separate mistake: `top_p` on its own is passed through to the model, but one request cannot set both `temperature` and `top_p` without a 400 error.